**Q: Hillclimb `state.json`: format, version marker, naming style?**

The file is JSON and follows version 2 of the hillclimb state schema. The version is identified by a top-level `schema` field:

```json
"schema": "hillclimb/v2"
```

Field names are `snake_case`, as in `perf_fields`, `metrics_md` and `best_variant`, so an adapter (the code that reads your run directory and produces the state) should not emit camelCase versions of those names. Arrays preserve order. That matters for `variants`, where the baseline is expected to come first. The renderer takes this file and produces the eval report, `report.html`.